To print Claude's reply in Ruby, loop over the response's content blocks and output `block.text` for those whose type equals `:text`, a symbol. The model can be named either by a symbol, as shown below, or by the constant `Anthropic::Model::CLAUDE_OPUS_5_6`. In the Anthropic Ruby SDK, the Claude API call that returns this response is `messages.create` on the client.

```ruby
anthropic = Anthropic::Client.new
message = anthropic.messages.create(
  max_tokens: 1024,
  messages: [{role: "user", content: "Hello, Claude"}],
  model: :"claude-opus-5-6"
)
message.content.each { |block| puts block.text if block.type == :text }
```